**Scopes for a dashboard of our Claude security control results?**

*Experienced with the Activity Feed, but Security posture is new to me. What must the Compliance Access Key carry?*

Select `read:compliance_org_data`. That scope reads an organization's Security posture, which is the current results of most of its security controls, along with the attestations that the response shows. It covers most controls rather than all of them.

The identity behind an attestation is gated separately. To read who made one, the key needs `read:compliance_user_data` together with `read:compliance_org_data`. What you get is a user ID, and only where the endpoint returns it. If your dashboard shows control results and attestations without naming the attester, the organization data scope is enough by itself.